Kwame builds internal software for a shipping company. He wants an assistant that can call a small function he wrote for freight calculations and can also look things up in the company's indexed route documents. He wonders whether one example covers both kinds of help.

One does. LlamaIndex, a data framework for LLM-based applications that benefit from context augmentation, provides an agent called `ReActAgent`. The notebook `ReAct_Agent.ipynb` shows how to use `ReActAgent` with Tools and with QueryEngine Tools. Kwame's freight function is the sort of thing he would offer as a Tool, and his document lookup is the sort he would offer as a QueryEngine Tool. He can find the notebook in the `third_party/LlamaIndex` folder of Anthropic's Claude Cookbooks repository on GitHub, anthropics/claude-cookbooks, where it sits among six cookbooks for building LLM applications using Anthropic and LlamaIndex.